Can a developer choose which parts of an agent's request receive a stored secret? In Claude Managed Agents (beta), the answer is yes for vault credentials of type `environment_variable`, whose secret is swapped in for a placeholder at egress. Request headers and the request body each have their own true-or-false switch, named `header` and `body`. Both switches live in one optional object placed beside `networking` on the credential. That object is `injection_location`, spelled `injectionLocation` in the Java and PHP SDKs and `InjectionLocation` in the C# and Go SDKs.